**Item types of `incomplete_content`**

`incomplete_content` shows the unfinished block of a paused response in Resumable Messages, a Claude API beta. Each item has one of six types, and new types can be added:

- `incomplete_text`
- `incomplete_thinking`
- `incomplete_connector_text`
- `incomplete_tool_use`
- `incomplete_server_tool_use`
- `incomplete_mcp_tool_use`

`redacted_thinking` has no counterpart here. When the response stops inside a `redacted_thinking` block, `incomplete_content` is empty.